Handing an agent a previously uploaded PDF, either by mounting it in the session's sandbox or by naming its `file_id` in a `user.message` event, depends on the platform in use. The choices are Claude Platform on AWS, Claude Models on Google Cloud (Anthropic managed), and the Claude API, with every model covered on each. Microsoft Foundry (hosted on Anthropic) has no listing for this use. The capability is Managed Agents support for the Files API, the Claude feature that stores uploads for reuse.